**Q: Where do I set cache TTL on `ClaudeLanguageModel`? Also want a breakpoint right after my long instructions.**

Neither setting exists. In Claude for Foundation Models, the beta Swift package that runs Claude behind Apple's `LanguageModelSession`, prompt caching is applied for you automatically, and there are no controls over it. You cannot choose the TTL (how long a cached entry lives), and you cannot choose where cache breakpoints are placed. Apple's Foundation Models provider protocol has no way to express those options, so the package leaves them out. An ordinary model setup needs no caching code at all:

```swift
ClaudeLanguageModel(name: .sonnet5, auth: .apiKey("YOUR_API_KEY"))
```

Use `.apiKey` in development only, since a key can be extracted from a shipped app; switch to App Attest or a proxy before release.